Holding the Organization Admin role and an eligible organization, the lead developer of a railway's timetable-checking tool has searched the workspace settings and can't find where to agree to the safeguards terms.

Terms for Enterprise Frontier Safeguards (EFS), a beta on Claude Platform, are accepted on the Programs page of the Claude Console, at platform.claude.com/settings/programs. The admin clicks **Accept terms** on the **Enterprise Frontier Safeguards** card. If that button isn't shown, the admin signs in to the Verification Portal at portal.anthropic.com, selects the organization, and clicks **Accept terms** there.

To confirm the result, the admin returns to the Programs page: an organization with access sees **Enterprise Frontier Safeguards** with a **Configure** button. Accepting turns on the Compliance API, and getting access doesn't turn EFS on for any workspace yet.